**Q: The effective-settings call in the Compliance API refuses my Compliance Access Key with a 403. Would swapping in our Console Admin API key get me past it?**

It wouldn't. Effective settings belongs to the set of endpoints authorized by the `read:compliance_org_data` scope, along with organizations, roles, groups and Security posture. A Console Admin API key (`sk-ant-admin01-...`) created on the Admin keys page in the Claude Console can't hold that scope, so it hits the same `permission_error`.

Your current Compliance Access Key (`sk-ant-api01-...`) was most likely created without `read:compliance_org_data`; the `Got:` list in the error message will confirm it. Because its scopes can't be changed, the fix is a new Compliance Access Key with `read:compliance_org_data` selected.